For a design-review tool, Aiko wants presenters to show a whole monitor or a single window, or to share computer audio. The host should be able to stop others from sharing, or let several people share at once.

The Zoom Video SDK puts these controls on `IZoomVideoSDKShareHelper`, returned by `getShareHelper()` on the root object. The Zoom plugin's Windows guide (anthropics/knowledge-work-plugins) lists its methods. Sharing starts with `startShareScreen(monitorId)`, `startShareView(hwnd)`, `startShareComputerAudio()` or `startSharingExternalSource(source)`, and ends with `stopShare()`. State checks are `isOtherSharing()` and `isSharingOut()`. Locking uses `lockShare(lock)` and `isShareLocked()`, and `enableMultiShare(enable)` handles multi-share. The whiteboard is reached one step further down: `getWhiteboardHelper()` returns an `IZoomVideoSDKWhiteboardHelper*`.

```cpp
IZoomVideoSDKShareHelper* share = sdk->getShareHelper();
if (!share->isOtherSharing()) {
    share->startShareScreen(monitorId);
}
```